**We're wrapping up a building site in Italy and there's a pile of paperwork to track. Does the Plintify plugin for Claude have anything for that stage?**

Yes, its `chiusura-cantiere` skill is the one for site closure. According to Plintify's listing in the Claude marketplace, the skill covers the closure checklist as the direttore dei lavori (works director) and the impresa (contractor) keep it. The list has one row per document. Examples named in the listing include the agibilità with its attachments and the dichiarazioni di conformità degli impianti, which are the declarations of conformity for building systems.